`forceRemoteSettingsRefresh` makes Claude Code exit when the startup fetch fails after cached server-managed settings have expired, which administrators should expect 24 hours after the last successful fetch. Without the setting, a developer on a saved Team or Enterprise claude.ai login usually can't start a session in that state. A session that does start can run with no server-managed settings, and its warning then says that no remote policy applies.